**Comparison: the problems behind three agent jobs at Asana**

Anthropic's September 29, 2026 article on Asana's human-agent teams reports that Claude powers any agentic work at the company that generates documents or runs complex tasks. Its three examples come from different teams, and each began with a different difficulty.

| Job | Who was affected | What went wrong |
|---|---|---|
| Answering product questions from a Slack channel | Sellers, customer success staff and subject-matter experts | The same questions were posted repeatedly, and experts were @-mentioned each time. |
| Briefing executives on at-risk renewals | Chief Customer Officer Josh Abdulla | Updates from customer success managers across thousands of customers globally could not be kept up with unless a dedicated person synthesized them. |
| Planning engineering cycles with Command | The engineering organization | Automatically generated changes bloated cycles, so cycle times and releases slipped. |

Chief Product Officer Arnab Bose diagnosed each case differently. For product questions, he ruled out a searchable knowledge base because answers are nuanced and keep changing: "You kind of need to have some amount of taste-making around what is the current state of the product."

The renewals problem was partly one of timing. Synthesizing updates for Abdulla's weekly executive briefing was tedious and left the process reactive, so that, by Bose's account, Abdulla learned of problems when leaders told him rather than when the data first showed them.

Engineering's trouble arose from automation itself. Asana had run loops that collected and synthesized customer feedback and then triggered coding agents to produce pull requests. Bose concluded that the bottleneck had moved from code generation to planning, decision-making and refinement. Asana's engineers now manage that loop in Command by Asana, a product for managing large engineering teams, where each team space holds 10 to 12 engineers working on one product.